`sec-default` ("security default") is a built-in Claude Code mod, meaning a TypeScript function that changes how Claude Code works. It loads first on Team and Enterprise plans and on any machine with managed settings. Its job is to stop mods that users install from doing risky things, such as overriding permission deny rules. Its source code can be viewed to see what it restricts. Admins can load their own mods first instead, but they need to add `sec-default` to their list to keep its restrictions.